# Code review: a Claude Managed Agents session meant to open pull requests

The submitted TypeScript starts a session for an agent that should fix a bug and open a pull request. The agent was created with the GitHub MCP server declared.

```ts
const session = await client.beta.sessions.create({
  agent: agent.id,
  environment_id: envId,
  resources: [
    {
      type: 'github_repository',
      url: 'https://github.com/owner/repo',
      authorization_token: process.env.GITHUB_TOKEN,
    },
  ],
});
```

**Blocking: no vault is attached.** The author appears to expect `authorization_token` to cover everything on GitHub, but two credentials are involved. The flow has three stages: the agent edits files in the mounted repository, pushes a branch through `bash`, and then calls the GitHub MCP tool `create_pull_request`. The push is authenticated by Anthropic's git proxy with `authorization_token`. The MCP call is authenticated by a vault, which holds the GitHub MCP OAuth credential. The `github_repository` resource by itself grants filesystem and git access only, so the last stage depends on the MCP side being complete.

**Suggestion: state the starting branch.** Without `checkout`, the session uses the repository's default branch. That is valid, but naming it makes the intent clear.

The revised call:

```ts
const session = await client.beta.sessions.create({
  agent: agent.id,
  environment_id: envId,
  vault_ids: [vaultId],
  resources: [
    {
      type: 'github_repository',
      url: 'https://github.com/owner/repo',
      authorization_token: process.env.GITHUB_TOKEN,
      checkout: { type: 'branch', name: 'main' },
    },
  ],
});
```

**Approved as is: the required fields.** The entry has `type`, `url` and `authorization_token`, the last being a GitHub Personal Access Token with repository access. API responses never echo that token back.